Can the streaming code be deleted now? A developer on a podcast-editing app asks this after letting the SDK execute the agent's clip-trimming function, hoping that one helper will handle the whole conversation.

It cannot. In Claude Managed Agents, the TypeScript SDK's session tool runner, `client.beta.sessions.events.toolRunner(...)`, runs allowed custom tool calls, sends their results and reconnects. It never sends `user.tool_confirmation` events, and it never shows the agent's messages. Without a second piece, the editor would see no replies and a call paused for approval would get no answer.

The app therefore runs its own loop in parallel with the runner. That loop opens `client.beta.sessions.events.stream(session.id)`, sends the `user.message`, prints text from `agent.message` events and answers each call whose `evaluated_permission` is `"ask"`. It reconnects until the turn is over. The runner needs the latest SDK, since an older one can run a denied call.